A wealth management adviser building a comparison slide wonders where the fund names and the figures should sit inside each column, and how wide the grid should be.

The table guidelines in the pitch-deck skill, from the Pitch Agent plugin in Anthropic's financial-services GitHub repository, answer by column type. Text columns are left-aligned, both the header and the content. Numeric columns are right-aligned or center-aligned, and the header matches the content, so a right-aligned column of figures gets a right-aligned heading.

On width, the table should fill its designated section completely. The guidelines also require that it be an actual table object, not text separated by tabs or pipe characters. The XML for building one is in the table implementation part of the skill's `reference/xml-reference.md` file.